**Demo script: a guided tour of the Console agent builder**

*Presenter notes for showing Claude Managed Agents, which is in beta, as is the Claude Console agent builder.*

**Opening.** "An agent definition has several parts, and this screen takes us through them one field at a time. I won't write any code during this tour."

**Model and system prompt.** "First I pick a model. Then I write the system prompt, and the builder gives me a full-width editor for it."

**MCP servers.** "This field accepts remote MCP servers. I add each one by entering its URL. Authentication happens here as well: this is where I authenticate the agent so that it can take action on my behalf."

**Tools.** "Next I extend what the agent can do. Two kinds of tools are offered in this field, a pre-built agent toolset and MCP tools."

**Skills.** "Skills have a field of their own, separate from Tools. I can attach Anthropic skills or custom skills, and they come from my organization's library."

*If someone asks why MCP came up twice:* the server is added and authenticated under MCP servers, while MCP tools belong to the Tools field.

**Test.** "The configuration is done, so I'll try it. Console includes an inline session runner, which lets me start a test session for this agent directly. I send a message, and the event stream appears while we stay on this page."

**Close.** Send two or three more messages, let the audience follow the events, and take questions about the four fields.